**Q: Experienced agent builder here. When the executor really does use Claude's advisor tool, what gain has been measured on coding?**

A small one. Anthropic tested the advisor tool (beta) on an internal agentic-coding benchmark, with Claude Opus 5.5 at `high` effort as the executor running the loop and Claude Fable 5.1 as the advisor. The executor consulted about 1.4 times per attempt, and 4% of attempts received no advice.

The pairing scored 90.1%, which is 1.7 points over Opus 5.5 alone at the same effort and at the edge of run-to-run noise. It cost $2.92 USD per attempt, about 2.1 times the executor alone. That result lands about on Opus 5.5's own effort curve, so the advisor bought roughly what more effort buys.